**Shared features and language idioms in Anthropic's client SDKs**

Every Anthropic client SDK for the Claude API starts from the same baseline. Each one is type-safe, each has an idiomatic interface, and each includes support for streaming, retries, error handling, and OpenTelemetry tracing. An idiomatic interface follows the conventions of its language, so the SDKs look different from one another. Six of them illustrate the point.

Java and PHP share the builder pattern. The Java SDK, `com.anthropic:anthropic-java` (latest version `3.27.0`), pairs it with `CompletableFuture` for asynchronous work. The PHP SDK, `anthropic-ai/sdk` on Packagist (latest version `1.25.0`), pairs it with value objects.

Go takes another route. Its SDK uses functional options and handles cancellation through contexts. The package is `github.com/anthropics/anthropic-sdk-go/v2`, and its latest version is `2.27.0`.

For .NET developers, the C# SDK targets .NET Standard 2.0+ and integrates with `IChatClient`. It is published on NuGet as `Anthropic`, with `13.25.0` as the latest version.

Ruby and Rust publish under the same name, `anthropic`, on different registries. The Ruby SDK on RubyGems (latest version `2.25.0`) supplies Sorbet types along with streaming helpers. The Rust SDK on crates.io (latest version `0.5.0`) offers an async client whose requests and errors are typed. Rust is the one client SDK in beta, a status to account for when a team chooses a language for a new service.